Mixing a voice recording with accompaniment audio through MegaScenes from Claude involves a link to the service and instructions for the task. The link to megascenes.com is supplied by a connector called Song Generator Megascenes. The instructions come from a skill called vocal-accompaniment-megascenes. Both are packaged together in one Claude marketplace plugin from MegaScenes, which is listed under the name Song Generator.